# Help desk queue: an organization admin answers four Claude key tickets

All four tickets concern Developer API keys, the secrets created in the Claude Console to call Claude.

**Ticket 1: "Did someone remove our workspace? The API says it isn't found, and I don't recognize the ID."**
It is still there. The 404 message ``Workspace `<uuid>` not found.`` identifies a workspace by UUID, so it won't resemble the `wrkspc_` value you sent in the `anthropic-workspace-id` header. Besides a nonexistent workspace, the message appears when a key works only in another workspace, or when the owner of an organization-scoped key lacks access. Your key is organization-scoped, and you lack access.

**Ticket 2: "I'm a member of the workspace, yet Messages requests fail."**
Your role there is Workspace User. That role, like Workspace Billing, can't send Messages requests, so the Claude API answers 403 `permission_error` with text such as `The account linked to this API key does not have permission for this endpoint.` I can change your role.

**Ticket 3: "I disabled a key I thought had leaked. False alarm, but I can't turn it back on."**
Stopping it was correct. Disable on the API keys page (`platform.claude.com/keys/api-keys`) is normally undone with Re-enable, but Re-enable doesn't work while **Allow creating new API keys** is off, and I turned that setting off this week. Avoid Delete if you want this key back, because deletion is permanent.

**Ticket 4: "What should we do for the next key?"**
Keep it in a secrets manager and rotate it on a schedule. Set an expiration at creation to shorten the time a leaked key remains usable. IP allowlisting, which is in beta, limits where a leaked key works.